**Claude & Code** is step 2 of the **Import from Claude** wizard in Claude Desktop on third-party (3P). In this step the wizard scans the machine for tasks and Code sessions left by an earlier Claude Desktop install and lists what it finds. The user then chooses how far back to include. When an administrator has set `allowedOrganizationUuids` under `claudeAiImport`, the wizard's option to import earlier sessions from the computer is turned off.